Tight response-time targets sometimes keep Claude Opus 4.7 on its most economical token level, which is strongest on brief, well-bounded jobs. Two prompt habits help when the work is larger. Spell out a checklist when the output has several sections, such as a summary, a risk list and next steps. For problems that need reasoning, include a line such as "This task involves multistep reasoning. Think carefully before responding." The level in question is `low` effort, set with `output_config.effort` in the Messages API.